# Decision Guide: Setting Up Prompt Evaluation for a Claude Application

**What has to be in place?**
Whatever form it takes, a typical prompt evaluation workflow for Claude moves through the same five stages. You draft a prompt, create an eval dataset of sample inputs, run that dataset through Claude, pass the responses to a grader that scores them, and then revise the prompt and go around again.

**Do I need a dedicated tool first?**
No single arrangement is required. Eval workflows can be assembled in many ways, and there are open source tools as well as paid ones. Learning the core process is what allows you to start with something small and scale up when the need appears.

**How large should the dataset be?**
A teaching example can work with three questions. Real-world evaluations might hold tens of records, hundreds, or thousands.

**Who writes the records?**
Two routes are available:

- Assemble the dataset by hand.
- Use Claude to generate the records for you.

**Which prompt version should I use?**
Use the one with the best score. Objective measurement of prompt performance is the main payoff of the workflow, because it lets you compare versions numerically instead of arguing over wording.

**Does the process end after one comparison?**
It does not have to. After picking the top-scoring version, you can keep iterating in search of an approach that scores higher still, feeding each new draft through the same five stages and comparing its result with the versions you have already measured.